**What version 1.0 of the Anthropic Python SDK dropped**

Version 1.0 of the Anthropic Python SDK shipped on August 20, 2026, with Python 3.10 as its lowest supported version. It also cleared out surface that had long been deprecated. Among the removals were:

- the legacy Text Completions API
- `temperature`, `top_p`, and `top_k` as parameters on Messages methods
- `compaction_control`, the tool runner's client-side option

The list is not exhaustive; the SDK's v1 migration guide gives every change with before-and-after snippets.